Failing the prefix check earns a Claude Fable 5.2 request a 400 error. One way to fail it is to resume a stored conversation after altering `system`, `tools`, or an earlier message. For that reason, prompt changes belong only in conversations that start fresh. The rule covers additions and removals alike: new text in the system prompt, a reworked tool description, and lines taken out of the system prompt or out of the notes and rules that agents carry.